Refining project terminology, optimizing architecture and planning large multi-session work each map to one skill in the Claude marketplace plugin Matt Pocock's Skills. When a project's terms need refining, the skill is `/domain-modeling`. Architecture optimization is covered by `/improve-codebase-architecture`. For planning work that is large and runs across several sessions, the plugin provides `/wayfinder`.

```
/domain-modeling
/improve-codebase-architecture
/wayfinder
```